A language tutoring app shows input counts that climb with every exchange, although students type only a sentence or two. The developer expected old messages to drop away on their own, as can happen in a chat product.

Standard Claude API requests accumulate tokens progressively in the context window, the text Claude can reference while responding. Previous turns are preserved completely. Each turn's input is all earlier conversation history plus the current user message, and the response Claude generates becomes part of the next turn's input. The third turn therefore carries two earlier student messages, two tutor replies, and the new message.

Chat interfaces such as claude.ai can also manage the window on a rolling "first in, first out" basis, which differs from this standard API behavior. For long tutoring sessions, server-side compaction is the primary strategy for managing the growth.